**Activity Feed coverage of plugin and connector reads**

The Activity Feed, the Compliance API's event log for Claude Enterprise, records almost none of the reads made against plugins and connectors. Reads through the beta Connectors API produce no activity at all. Among Plugins API reads, one can be recorded: downloading a plugin's files from a member's personal marketplace, logged as `claude_plugin_archive_accessed`. Listing plugins, versions, shares, installation settings or marketplaces adds nothing to the feed.